At the end of a quarter, an IT service lead named Kwame owes his director a summary of his help desk team's work. He also sends shorter updates each week about one migration project, and he wants to tell Claude which span of time and which subject each report should cover.

The `/status-report` command in the Operations plugin, from Anthropic's anthropics/knowledge-work-plugins repository, takes both as arguments. Its argument hint is `[weekly | monthly | quarterly] [project or team]`. The first part sets the reporting period, with weekly, monthly and quarterly as the choices. The second part names the project or team the report is about. Kwame's two reports could be requested like this:

```
/status-report quarterly help desk team
/status-report weekly email migration
```

The period and the project or team also appear in the report's title line.